**`docker compose up --build -d` for self-hosted Claude Managed Agents**

`docker compose up --build -d` builds and starts the Compose stack of self-hosted Claude Managed Agents. A second command follows the log of the server, whose service name is `cma-server`:

```bash
docker compose up --build -d
docker compose logs -f cma-server
```

Watch for a line containing `msg="cma-server listening"`. When it appears, press Ctrl+C to stop following the log.